Before trusting a savings estimate for a Claude API project, a reader wants to know what was in scope, what quality had to hold, which baseline and platform applied, and which pages were fetched on which dates. A `/claude-api cost-optimize` report answers these points first and presents the token profile second. Once the selected cost levers and their measured expectations are added, the material belongs to the cost profile and plan.